**Pre-upgrade checklist for an MCP tunnel release (Claude Enterprise)**

Work through this list before every install or upgrade of the tunnel stack. Anthropic's release workflow signs the Helm chart and the `tunnel-gateway` and `tunnel-client` images, but Helm, Argo CD and Docker never look at those signatures. The check is yours to run.

1. **Get the tool.** You need cosign 3 or later.
2. **Get the reference values.** Open the MCP tunnel releases page and copy the chart version and three digests: chart, gateway and client. Each digest begins with `sha256:`. Don't read them from the registry, since an older signed release passes the signature check just as the current one does.
3. **Confirm the signing identity.** When the identity changes, the releases page publishes the new value for `--certificate-identity-regexp`.
4. **Check signature and provenance on all three artifacts**, with your digests in place of the placeholders:

```bash
(
  set -- \
    --certificate-identity-regexp '^https://github\.com/anthropics/(mcp-gateway|tunnel)/\.github/workflows/publish\.yml@refs/heads/main$' \
    --certificate-oidc-issuer https://token.actions.githubusercontent.com
  for REF in \
    us-docker.pkg.dev/anthropic-public-registry/charts/tunnel@<chart-digest> \
    us-docker.pkg.dev/anthropic-public-registry/images/tunnel-gateway@<gateway-digest> \
    us-docker.pkg.dev/anthropic-public-registry/images/tunnel-client@<client-digest>
  do
    cosign verify "$@" "$REF" > /dev/null &&
      cosign verify-attestation --type slsaprovenance1 "$@" "$REF" > /dev/null &&
      echo "Verified $REF" || exit 1
  done
)
```

5. **Count the output.** Three lines starting with `Verified` mean that you can deploy by these digests. Any smaller number means that the release must not be deployed.
6. **Copy the release if needed.** Installs that use a private registry copy the release there once all three artifacts have passed.